**`ToolError` and `ToolAnnotations` imports (MCP Python SDK version 2)**

`ToolError` and `ToolAnnotations` are two names used when writing tools for an MCP server, and version 2 of the MCP Python SDK keeps them in different modules:

```python
from mcp.server.mcpserver.exceptions import ToolError
from mcp.types import ToolAnnotations
```

Raising `ToolError` inside a tool marks its result as failed. `ToolAnnotations` is passed to the `@mcp.tool()` decorator to describe the tool's effect on data, as in `ToolAnnotations(read_only_hint=True)` for a tool that only reads.